**I'm new to state AI law and someone mentioned a Nebraska bill about chatbots. What is it, and what does it cover?**

They likely meant LB 525, the Conversational AI Safety Act. According to the AI Governance Currency Watch, the list of fast-changing AI law kept in the ai-governance-legal plugin of Anthropic's claude-for-legal repository, Nebraska's LB 525 was signed on April 14, 2026. The file summarizes its content as two disclosures: disclosure to minors, and a disclosure that the chatbot is not human. That status is given as of May 2026, and the file points to the Nebraska Legislature as the source to check before relying on the entry.